**When to omit `thread` with async tools**

The `thread` field of the Claude Messages API (beta, header `message-threads-2026-08-12`) keeps a conversation on the server briefly, so each turn uploads only new messages. It suits async tools poorly when calls routinely outlast the thread. A late result, meaning an async call's result delivered in a later request, gets a 404 error once the thread has expired, and that forces a full replay. If this would happen to most of your late results, send the conversation without `thread`.